During a morning incident at a food delivery company, Claude Tag has posted a diagnosis blaming a recent deploy. A database engineer who is not on call knows about a migration that ran at the same time and thinks it is the real cause. He hesitates, assuming only the on-call engineer or the person who set Claude up can change its direction.

He can speak up directly. With Claude Tag, anyone on the team can answer, correct or steer Claude by replying in the alert's thread. He writes a reply in that thread mentioning the migration and asking Claude to look at it. The rollback is the exception to this openness: Claude runs it only after the on-call engineer approves it in the thread.